**If I sum `amount` from the analytics cost endpoint, does that total include what we pay for Priority Tier?**

No. The commitment fee is billed separately and isn't in the data from the Usage and Cost Analytics API (beta). Requests served under your Priority Tier commitment show up on `GET /v1/organizations/analytics/usage` with `service_tier: "priority"`, but on `GET /v1/organizations/analytics/cost` their tokens add zero to both `amount` and `list_amount`, since the commitment covers them.

Two things fall outside that coverage. Web search on priority requests is billed at the standard rate. Requests that exceed your committed capacity are served at the standard tier and priced that way too. For a full picture of spend, add the commitment fee from your separate billing.